**Handing a recipe link to a meal-planning agent**

The backend of a meal-planning app has a custom tool that searches the company's catalog and returns recipe URLs. Its agent runs on Claude Managed Agents, which is in beta under the header `managed-agents-2026-04-01`, and the session uses async tools. The agent has to read the chosen recipe page before it builds a shopping list.

The developer should pass the link along in two steps:

1. Check that the URL from the custom tool's result is one the application expects, for example a page on the company's recipe site.
2. Send that URL to the session in a `user.message` event.

This extra step is needed because web fetch, although supported with async tools, might not treat a URL from a custom tool's result as a URL that appeared in the session. The check comes first, and the `user.message` follows only for a URL that passes it.